On liquidated damages, the wage-hour-qa skill in Anthropic's claude-for-legal employment-legal plugin states that under 29 U.S.C. §216(b) they equal the unpaid back pay, which doubles the amount. The exception, under 29 U.S.C. §260, applies when the employer proves to the court's satisfaction that the violation was in good faith and based on reasonable grounds to believe it was not a violation. Because the employer carries the burden of avoiding them, the skill assumes by default that FLSA liquidated damages apply.